**Anthropic PHP SDK 0.34.0 and 0.38.0 for Claude Managed Agents**

Version 0.34.0 of the Anthropic PHP SDK (2026-06-30) added five Claude Managed Agents capabilities: event delta streaming, agent overrides, reverse pagination, vault credential injection scoping, and webhook events for agents and deployments. Version 0.38.0 (2026-07-22) added three more for Managed Agents, namely model effort, initial session events and threads delta streaming.